**Q: I've clicked "Continue with email" on the Claude Console and keep refreshing my inbox, but nothing shows up. What should I try?**

There are four things to do when the Claude Console login email doesn't arrive:

- Look in your spam and junk folders for emails from @mail.anthropic.com.
- Check the emails that your mail server has quarantined.
- Whitelist @mail.anthropic.com in your email settings, which marks that domain as an allowed sender.
- Wait a few minutes and try logging in again.

The message you are looking for has the subject line "Secure link to log in to Claude Console." If your address is a business, government, or .edu one, you may need your IT department to adjust the email security settings.